Developing drug dependency or drug abuse may be considered serious in a trial participant, and so may convulsions or blood dyscrasias that lead to no inpatient hospitalization, or allergic bronchospasm that requires intensive treatment at home or in an emergency room. These cases are examples of important medical events, which are judged on appropriate medical grounds. They close the example definition of a serious adverse event (SAE) in the NIH/FDA clinical protocol template of the clinical-trial-protocol skill in Anthropic's anthropics/healthcare repository.